**Can TestDino manual cases only be narrowed down by suite and a text search? I'd like to pull out the flaky, high-priority ones.**

There are more options than those two. The testdino-manual-tests skill in the TestDino plugin lists eleven common filters, taken from the TestDino docs: search, suite, status, priority, severity, type, layer, behavior, automation status, tags, and flaky flag. Priority and the flaky flag, the two properties you care about, are both on that list. Severity appears as its own filter, separate from priority, and automation status is likewise distinct from status. The skill presents these as the common filters for working with manual QA test cases.